**A recently failed plugin stdio server isn't started in a debug session**

If a connection to a plugin's stdio MCP server failed less than 15 minutes ago and you now run `claude --debug` to investigate, Claude Code doesn't start that server. To capture the error it prints at startup, you need to start it by hand. Type `/mcp` in the new session, open that server's menu, and choose **Reconnect**. Read the debug log after that step.